Pasting the same brand guidelines and approved lines into every new Claude chat is avoidable. Store those files and the standing instructions once, start new chats from that place, and every one of them draws on the material. Claude calls this container a project. Marketers can build one around the brand as a whole, around one launch, or around a campaign that runs for a long time.